**Which permission covers groups and which covers group spending**

Someone who needs to adjust how much a team can spend in a Claude Enterprise organization must be an Owner, a Primary Owner, or hold a custom role with Billing at "Can manage." That person sets group spend limits under Organization settings > Usage. Organizing members into teams calls for a different permission: a custom role needs Identity & Access at "Can manage," although Owners and Primary Owners qualify here too. That work happens under Organization settings > Groups. Both capabilities belong to Enterprise plan organizations.